List the plugin's versions is the first step after a Create a version request fails unclearly in the Claude Platform Plugins API. You do not need to inspect the whole list. Look at the versions that are newer than the `latest_version_id` you recorded before the upload. If no ID was recorded, use time as the cutoff and look at the versions created since your first attempt.